To learn how many distinct chat conversations used a connector while members had Chat and Cowork unified (Cowork's features inside claude.ai chat) on, a Claude Enterprise organization reads the `distinct_conversation_connector_used_count` field under `chat_cowork_unified_metrics.chat` in the Get Connector Usage response from `GET /v1/organizations/analytics/connectors`. The counting method matches the field of the same name in `chat_metrics`. Expect a typical error below 2% when querying a date range, since the figure is then an approximation, and expect null on an aggregated row for which no distinct count can be computed.